**Tracing the Claude Mythos models across cloud platforms**

Support for classifier refusals, the responses in which a safety classifier has declined a request, is listed per platform and per model. Following the Claude Mythos family through the Messages API lists shows how much the platforms vary.

Claude Models on Google Cloud has full coverage. Both the Anthropic managed and Google managed variants list Claude Mythos 5.2, 5.1 and 5, alongside Claude Fable 5.2, 5.1 and 5, Claude Opus 5.6, 5.5 and 5, Claude Sonnet 5.6 and 5.5, and Claude Haiku 5.5.

Amazon Bedrock lists two Mythos versions, Claude Mythos 5.1 and Claude Mythos 5. Its other six models are Claude Fable 5.1, Claude Fable 5, Claude Opus 5.5, Claude Opus 5, Claude Sonnet 5.5 and Claude Haiku 5.5. Amazon Bedrock (bedrock-runtime) has a different pair, Claude Mythos 5.2 and Claude Mythos 5.1. Between the two Bedrock platforms, Claude Mythos 5 belongs only to Amazon Bedrock, while Claude Mythos 5.2, Claude Fable 5.2, Claude Opus 5.6 and Claude Sonnet 5.6 belong only to bedrock-runtime.

Two platforms list no Mythos model. Claude Platform on AWS has nine models: Claude Fable 5.2, 5.1 and 5, Claude Opus 5.6, 5.5 and 5, Claude Sonnet 5.6 and 5.5, and Claude Haiku 5.5. Microsoft Foundry (hosted on Azure) has the shortest list, with Claude Opus 5.5, Claude Opus 5, Claude Sonnet 5.6, Claude Sonnet 5.5 and Claude Haiku 5.5. It also omits the Fable family and Claude Opus 5.6, which Microsoft Foundry (hosted on Anthropic) lists together with all three Mythos versions.